For intelligence on drugs in development, on clinical trials, or on deals, the Claude marketplace lists a plugin built for those three subjects. Springer Nature is the company behind it, and the plugin takes the form of an MCP server that can be added to Claude from its listing. Its name is AdisInsight, and the page for it is at https://claude.com/marketplace/plugins/adisinsight.